Seven numbered subsections, 1.1 through 1.7, set out the kinds of auto coverage that the made-up insurer Acme Insurance offers in its sample claims manual. They run from collision and comprehensive through liability, uninsured/underinsured motorist, personal injury protection and rental reimbursement to full glass. Each carries a code that begins with COV-, such as COV-PIP for personal injury protection. Together they form Section 1, "Coverage Types & Definitions", which opens the manual kept in the `cost_optimization/assets` folder of Anthropic's Claude Cookbooks.